Half of a ski-resort operator's software is a C# booking back office, and the other half is a Rust service that reports lift status. Both should call Claude under the same AWS permissions and the same AWS bill, and each team needs to know what to install.

Claude Platform on AWS provides that: Anthropic operates it, IAM controls access, and billing runs through AWS Marketplace. The C# team adds a dedicated package and constructs its client.

```bash
dotnet add package Anthropic.Aws
```

```csharp
var client = new AnthropicAwsClient();
```

The Rust team turns on the `aws` feature of the `anthropic` crate.

```bash
cargo add anthropic --features aws
```

```rust
let client = anthropic::platforms::aws::Client::from_env()?;
```

Both services need an AWS region (`AWS_REGION`) and a workspace ID (`ANTHROPIC_AWS_WORKSPACE_ID`), and neither value falls back to a default. Model IDs in both languages are bare, for example `claude-sonnet-5-6`.